**Avoiding confident but stale answers about tools and models**

Partial knowledge of a product name can produce an outdated answer that sounds authoritative. To counter this when running Claude Fable 5.1 at `low` effort, where it calls search tools less readily than Claude Fable 5, add a verification nudge to the system prompt. The nudge should say that unfamiliar names, and names from quickly changing fields such as AI models and developer tools, must be searched before the reply. At least one query should carry the name exactly as the user typed it, and having some background on the name does not excuse skipping the lookup.